**Glossary: the moving parts of a programmatic-access MCP tunnel install**

The terms below apply to Anthropic's Helm chart for MCP tunnels, a Claude Platform feature in research preview.

**Programmatic access.** This is the recommended way for the chart to authenticate to the Tunnels API. The operator handles no secrets by hand, because the chart obtains and stores them.

**Setup component.** This part of the chart exchanges the cluster's projected ServiceAccount token through Workload Identity Federation. It then fetches the tunnel token, generates a CA and server certificate, registers the CA with Anthropic, and keeps all of it in a Kubernetes Secret.

**Federation rule.** The setup component authenticates through this rule, whose ID starts with `fdrl_`. Its scope must be `workspace:manage_tunnels`.

**Workspace membership.** The Tunnels API authorizes against the workspaces that the rule's service account belongs to. When the tunnel lives outside the organization's default workspace, that service account has to be added to the tunnel's workspace.

**Renewal CronJob.** Once a day, this job renews the server certificate if needed. It uses a ServiceAccount distinct from the setup component's and works locally without calling the Tunnels API. The chart grants the Kubernetes RBAC that it needs, and the federation rule does not have to include it.

**Token version.** `tunnel.tokenVersion` in `values.yaml` is a quoted string that controls rotation of the tunnel token. Incrementing it rotates the token on the next upgrade of the release:

```yaml
tunnel:
  tokenVersion: "2"   # was "1"
```

The token and the certificate therefore change on different triggers: an operator's edit plus an upgrade for the token, and the daily job for the certificate.